At a physical therapy practice, the one IT generalist has been asked to build a dashboard screen that shows the clinical notes available from Zoom. He has no identifiers for individual notes yet, so he needs the call that returns a list.

In the Zoom Healthcare API, that call is:

```
GET /clinical_notes/notes
```

The healthcare reference in the Zoom plugin, a partner-built Claude plugin in Anthropic's knowledge-work-plugins repository, gives its summary as "List clinical notes". The path has no `{noteId}` placeholder and is used with the base URL `https://api.zoom.us/v2`.

Its operation ID, the name that labels the operation in the inventory, is `GetClinicalNote`. The name reads as singular even though the operation lists notes. It is also one letter away from `GetaClinicalNote`, the operation ID for getting one note at `/clinical_notes/notes/{noteId}`. For his list screen, `GetClinicalNote` is the operation to look up.